**Troubleshooting: errors on Claude Admin API sensitive actions**

Sensitive actions are Admin API requests in a Claude Console organization that can change access, weaken protections, or move data. When one fails, read the code in `error.details.error_code` of the response and match it to an entry below.

**403, code `api_key_sensitive_actions_disabled`.** The request was authenticated with an API key. Switch to an access token and unset `ANTHROPIC_API_KEY`. Supplying a token is not enough while the variable remains, since the SDK and the `ant` CLI pick the key whenever both are set.

**400, code `cannot_remove_last_rbac_role`.** Carrying out the request would leave no admin in the organization. Give another person the admin role, then repeat the request.

**400 without a code, on a request concerning an admin.** Check the credential and the sending address against the rules for managing admins, which means inviting an admin, granting the admin role, or changing or removing an admin:

- A token from signing in with the `ant` CLI qualifies if you are an admin. With IP allowlisting on, it has to be used from a listed address.
- A token from a federation rule does not qualify, even with the `org:admin` scope.

If the credential and the address both pass, your organization might not support admin management through the API. Try the same change in the Claude Console.